`resultType` is the field of a result that tells an MCP client where its request stands in Model Context Protocol version 2026-07-28. The value `"input_required"` marks an `InputRequiredResult`: the client must provide additional input before the server can complete the request. The value `"complete"` indicates that the request completed successfully, as on this final `CallToolResult` for a tool call (`_meta` omitted):

```json
{
  "jsonrpc": "2.0",
  "id": 2,
  "result": {
    "resultType": "complete",
    "content": [
      {
        "type": "text",
        "text": "Booked flights EX101 and EX102 and a sea view room at the beachfront hotel."
      }
    ]
  }
}
```